**Q: Our allowlist is on, so only approved desktop extensions can ever run on company laptops, right?**

No, don't treat it as a guarantee. The desktop extension allowlist on Team and Enterprise plans limits what members can install in Claude Desktop and turns off installed extensions that don't qualify, but you shouldn't rely on it alone to control what runs on a computer. It also offers no protection against someone tampering with local MCP file contents after an extension is installed. When you need extensions off on a particular machine, have an IT administrator set a device key, which is a setting that your device management tool installs on the computer. Setting `isDesktopExtensionEnabled` to `false` stops installed extensions from loading there.